**Oldest, newest, or all: the allowed thinking omissions**

Thinking blocks can be omitted from a Claude API conversation in three patterns on models with preserved thinking, such as Claude Opus 5.6: the oldest ones, the newest ones, or all of them. Blocks in between must not be left out. Each block records the one it was produced after, so a gap makes later blocks invalid. Whatever is omitted is reasoning that Claude loses, and a block that has been taken out must remain out on later requests.